To log just the thinking from a Claude API response in C#, a LINQ query has to reach the object inside each list item before testing its type. The items are wrappers over a union of block types, so the query first projects them with `.Value` and then applies `OfType<T>`. The same chain with `TextBlock` yields the text. In the Anthropic C# SDK the wrapper type is `ContentBlock`.

```csharp
// response is the result of client.Messages.Create
foreach (var t in response.Content.Select(b => b.Value).OfType<ThinkingBlock>())
{
    Console.WriteLine(t.Thinking);
}
```